**Giving an uploaded file a limited lifetime in the Claude API**

A file sent to the Claude API can be set to expire at any point from one hour to ninety days after upload. The lifetime is expressed in seconds, so the permitted range runs from 3600 to 7776000, and one day would be 86400. Expiry cannot be undone, because the file's bytes become unavailable for good. The setting is the optional `expires_in_seconds` field in the form-data body of the beta Upload File call, `POST /v1/files`.